`/claude-api list what breaks moving to claude-sonnet-5-6. Don’t edit code.` is a prompt for developers who are moving from Claude Sonnet 5.5 to Claude Sonnet 5.6. It has Claude list what would break in the move, and its second sentence tells Claude to leave the code as it is. Developers who use a cloud platform have a step to take before updating their code: checking that platform's model ID and setup for Claude Sonnet 5.6.